Nine Claude models can return up to 300k output tokens in batch processing: Claude Haiku 5.5, three Sonnet models (Claude Sonnet 4.6, 5, and 5.5), and five Opus models (Claude Opus 4.6, 4.7, 4.8, 5, and 5.5). The capability is in beta and applies to the Message Batches API. A synchronous Messages API call to Claude Haiku 5.5 remains capped at 128K output tokens. To get the higher batch ceiling, a request carries the beta header `output-300k-2026-03-24`.